A backend developer named Tomás keeps opening Claude Code, typing one question, copying the answer and closing the session again. He would rather fire the question from his shell and get the answer printed back.

Claude Code's `-p` flag, also spelled `--print`, does this. Added to a `claude` command together with a prompt, it runs Claude Code non-interactively. For a question about the codebase, Tomás runs:

```bash
claude -p "What does the auth module do?"
```

The response is printed. When he wants Claude to change code rather than explain it, he also lists the tools it may use without asking:

```bash
claude -p "Find and fix the bug in auth.py" --allowedTools "Read,Edit,Bash"
```

Here `--allowedTools` auto-approves the Read, Edit and Bash tools for that run.